**Questions about a quiet re-review from Claude Code Review**

These answers concern Claude Code Review, the managed service that posts findings on GitHub pull requests in repositories where a Claude organization has turned it on.

*My push started a second review, and it said little. Is the rest of my pull request clean?*

Not necessarily. A later review that starts on its own looks mainly at what changed since the previous one. Read the review body: if findings were left out for that reason, a sentence there gives their number.

*The sentence ends "outside the scope of this re-review and not posted". What does it count?*

It counts findings on code that hasn't changed since the last review. The other ending, "found and not posted", counts nits (minor issues worth fixing) and pre-existing findings (bugs that predate the pull request).

*How do I get those reported?*

Post `@claude review` at the start of a new top-level comment on the open pull request. That review takes in the whole pull request again and reports both kinds of findings. You need write, maintain, or admin permission on the repository.

*The full review flags a pattern that our project accepts. Can we change that?*

Yes. `REVIEW.md` and `CLAUDE.md` change what Claude flags in the repository. For a kind of finding that keeps coming back, ask a maintainer to add a rule to `REVIEW.md`. To dismiss one finding, resolve its thread on GitHub; replying leaves the thread open. If the pull request has a **Claude Approvals** check, that check may not count your resolve.

*Who decides whether pushes start reviews across the repository?*

An Owner or Claude Ship admin does. Those roles turn on Code Review and choose when reviews run and at what level.